**An older integration still works, so why plan a change?**

Code that seeds the start of Claude's answer keeps running as long as it targets a model older than the Claude 4.6 generation. Pointing the same Claude API code at a Claude 4.6 or later model, or at Claude Mythos Preview, breaks it, because those models do not accept a seeded final assistant turn. In most use cases the newer models can do without the technique, thanks to advances in intelligence and instruction following. The technique is known as prefill, or a prefilled response.